A log line meant to record Claude's reasoning can turn out to hold an empty string even though thinking was active. On Opus 4.7+, Sonnet 5+, Mythos 5/5.1/5.2 and Claude Fable 5/5.1/5.2 this is what the default, called omitted, produces. Summarized reasoning text is returned only to requests that opt in. For code on the Anthropic PHP SDK, the opt-in is one more entry in the `thinking:` array, the `display` key.

```php
thinking: ['type' => 'adaptive'],                            // empty thinking text on these models
thinking: ['type' => 'adaptive', 'display' => 'summarized'], // summarized thinking text
```